It is Friday afternoon, and Anika, who manages hiring for a chain of restaurants, has decisions to enter in Greenhouse. Two people advance to the next round, one was turned down by mistake, and one has accepted a job.

The official Greenhouse MCP server gives Claude tools for applications and the hiring pipeline, meaning the stages that applicants move through. According to its Claude marketplace listing, Claude can see every application by job and stage, move candidates forward, reject or unreject them with the right reason, convert prospects, and record hires. Anika can ask Claude in plain language to move the two candidates forward, unreject the one turned down in error, and record the hire. If she has a prospect ready to enter the process, the server also includes `convert_prospect_to_candidate`.